Length does not make a list of Claude API latency options more useful. The person reading it has a decision to make about how to shorten the wait, and only a handful of items affect that decision. Those items belong in the report, along with a note on which options have not been tested. Adding entries that have no bearing on the choice is the mistake known as padding the list, one of the ways latency work tends to go wrong.